**Q: After a Claude Messages API call comes back, can I tell where the model ran? I'd like to log it next to the token counts.**

Yes, and it sits in the same object as those counts. The response's `usage` object has an `inference_geo` field that reports where inference ran for the request:

```json
{
  "usage": {
    "input_tokens": 25,
    "output_tokens": 150,
    "inference_geo": "us"
  }
}
```

With the Python SDK, read it as `response.usage.inference_geo`:

```python
import anthropic

client = anthropic.Anthropic()
response = client.messages.create(
    model="claude-opus-5-6",
    max_tokens=1024,
    inference_geo="us",
    messages=[{"role": "user", "content": "Hello"}],
)
print(response.usage.inference_geo)
```

The name appears twice here. As a request argument, `inference_geo` states where you want inference to run, and in `usage` it tells you where inference took place.